Decide whether a Claude Managed Agents session needs a cost limit before starting it. A session that was created without one has no way to gain one later. For code using the Anthropic C# SDK, the moment to act is the beta call `client.Beta.Sessions.Create`: include the limit there, as a string of cents in `MaxListCost`'s `Amount`, inside the `Budget` parameter.